**How long do I have to keep `prefix_mismatch_behavior` set after changing the advisor's model? Just for the switch itself?**

For the rest of the conversation. Changing the `model` or `caching` of the Claude API advisor tool (beta), or removing the tool, invalidates the thinking blocks in the history. Where the history-editing check is enforced, which includes every account on Claude Opus 5.6, Claude Sonnet 5.6, Claude Fable 5.2 and Claude Mythos 5.2, the way past the resulting 400 is `thinking.block_binding.prefix_mismatch_behavior` set to `"drop_block"`.

The requirement covers the editing request and every later request, so a one-time flag on the switch falls short. Store it as conversation state and send it each time, along with its beta, `thinking-binding-controls-2026-08-01`. Making the change in a new conversation spares you the setting.